Shift+Left and Ctrl+] are keyboard shortcuts in Claude Code's fullscreen mode that Anthropic shipped the week of December 14–18, 2026. Pressing Shift+Left while the prompt is empty produces a cursor, and text can be selected from that cursor. Pressing Ctrl+] opens whichever link sits under the cursor. The first shortcut is described for an empty prompt, and both belong to fullscreen mode.